**Sessions went silent after I changed `pool_mode`**

*Prepping self-hosted Claude Managed Agents for 0.20.0, I flipped PgBouncer from transaction to session mode and reloaded it. Some API calls now fail and sessions hang. What did I miss?*

You skipped reconnecting the servers. When PgBouncer changes mode without a restart, some API requests fail, and sessions can stop answering for several minutes unless you restart your servers.

The switch has two steps. First, set `pool_mode` to `session` in `pgbouncer.ini` or in your provider's settings, and change any override for your database or user as well. Second, reconnect the servers: either stop a self-run PgBouncer with its `SHUTDOWN` command and start it again, or, after a reload or on a provider-managed PgBouncer, restart your servers right after the change.